Added hosts, the Docker Compose hosts beyond the first host of a Claude Enterprise MCP tunnel, each need a copy of the new certificate when the install switches to a certificate authority (CA) that setup added. The switch itself is done on the first host, and copying the certificate to every added host is part of serving it. Research preview tunnels follow this repair only on release 3.0.0 or later.